**Q: Getting a 403 when I create a Claude Tag Bundle, even though the same key reads fine. What's wrong with it?**

Look at `error.details.error_code` in the response body. The Claude Tag API uses separate API key scopes: `read:claude_tag` for a read and `write:claude_tag` for a change. The beta Create Bundle call, `POST /v1/organizations/claude_tag/bundles`, is a change, so a key holding only the read scope gets HTTP 403 with `api_key_scope_missing`.

A second credential error also comes back as 403. `organization_level_scoped_api_key_required` means the credential is not a scoped API key bound at the organization level. To create a Bundle, use an organization-level scoped key that has `write:claude_tag`.